# Session plan: sorting out a decision with Claude Whiteboards

This plan uses Claude Whiteboards, the beta shared board on Pro, Max, Ultra, Team, and Enterprise plans, to move from scattered notes to a board you can carry into another tool.

## Before the session

Create the board from the Artifacts tab. With the new look, the route is "Library," then "New," then "More." Pick the Whiteboards tile, labeled "Whiteboard." Describe what you want to work through in the chat box, or dictate it, and send it.

## During the session

Match the request to the problem in front of you.

- **Ideas are scattered.** Ask Claude to regroup the board by theme.
- **Sequence is unclear.** Ask Claude to turn the board into a timeline.
- **A jump between two steps looks too large.** Ask what's missing between them. Claude places its suggestions on the board for you to check, so review them before relying on them.
- **Only one cluster needs attention.** Drag across that region of the board, and your question to Claude applies to that part alone.

One workable order is to regroup first, look for gaps second, and question individual regions last.

## After the session

If the work continues elsewhere, use "Send to." The destinations are Lucid, Miro, and Zoho Vani, and more are being added over time.